**Can I treat `max_uses` as a hard ceiling for cost planning?**

*I'm estimating worst-case fetch counts for a Messages API research feature built on Claude's web fetch tool. What number should go in my spreadsheet?*

Without `max_uses` there is no number to enter, since web fetch has no default limit. Adding the optional parameter caps the fetches in a single turn:

```json
{"type": "web_fetch_20250910", "name": "web_fetch", "max_uses": 10}
```

Check whether you use Resumable Messages, which are in beta. When a turn is resumed with a resumption token, `max_uses` applies to each request separately, so the whole turn can make more than 10 calls. On tool versions with dynamic filtering (`web_fetch_20260209` or later), fetches run from code execution in a turn's earlier requests also go uncounted. Managed Agents provides web fetch without `max_uses`.